A tech lead, Jonas, wants to know why Claude Code refused his cloud review, and he is about to count changed lines by hand. The refusal from `/code-review ultra` already has the numbers, as in this example:

```text
Diff is too large for ultrareview: 812 files, 96,410 lines changed (limits: 500 files, 8,000 lines). Largest files: package-lock.json (41,904 lines), dist/bundle.js (18,210 lines), src/generated/api.ts (9,876 lines). Pass a closer base branch (`/code-review ultra <branch>`) to narrow the scope, or split the change.
```

The message states the limits in effect (500 files and 8,000 lines in this example), the size of the diff, and the files contributing the most changed lines. Before v2.1.216, it showed only the raw diff statistics.

Opening a pull request won't get Jonas around the check, since the same limits apply. That form begins `PR #<N> is too large for ultrareview` and names the PR's file and line counts.